**Entering the federated identity in a perimeter rule**

*Q: What value do I type for "the federated identity" in a VPC Service Controls ingress rule for Claude Tag's Google Cloud connection? And can I forget about the rule once it's saved?*

Enter the same `principal://` or `principalSet://` member that you granted access to when you set up IAM for the connection.

The rule needs upkeep if it names individual agents, an agent being Claude's identity in one Slack channel. Update such a rule whenever you add an agent or an agent's ID changes. The federated identity goes in the rule for `iamcredentials.googleapis.com` when the connection names a service account, and in the rule for the Google API that Claude calls when it doesn't name one.